An invitation to a Claude Enterprise organization sent to the wrong address can be taken back while its status is `pending`, which stops the emailed link from working. After acceptance, remove the member instead, since withdrawal then fails with 400, just as it does once the invite has `expired`. With a `write:members` key, the Python SDK call is:

```python
deleted_invite = client.organization.invites.delete("invite_01QrStUvWxYzAbCdEfGhIj")
```

It corresponds to the Admin API's `DELETE /v1/organizations/invites/{invite_id}`.